**Stopping repeated verification POSTs at a victim URL (MCP Events)**

An attacker who subscribes someone else's URL many times with different subscription `arguments` cannot multiply the verification POSTs that the victim receives. The MCP Events extension (SEP-3415, created 2026-10-05) achieves this by leaving `arguments` out of what verification is tied to. A passed handshake, an allowlist hit or a well-known match also stays valid when the subscription is refreshed. A second principal using the same callback URL must still face its own challenge, however. Both properties follow from caching verification per `(principal, url)` pair.